**Finding reliability risks from Claude**

A team that wants to locate reliability risks in its systems can do so through chaos experiments, which involve injecting faults into those systems. Designing such experiments, running them and analyzing them is the stated job of the Steadybit connector in the Claude marketplace. The company's product behind that connector, Steadybit, describes itself as a platform for reliability and chaos engineering.